**How much of the rulebook does a typical Claude API call use?**

The answer decides where a large rulebook should live. When most calls rely on most of its content, it belongs in the prompt, because a document in the cached prefix costs little. It also stays inline if the project's eval reveals failures on cases that depend on rules the model would have to look up. Otherwise, sending the whole text every time is avoidable: Claude can pull just the relevant sections when needed, once the document is moved behind a tool or skill.